"Start with everything closed and let me open doors one at a time." That is how a craft brewery's developer describes the network she wants for an agent that analyzes fermentation logs.

The `limited` policy in Claude Managed Agents works that way. It is set in the `networking` block of an environment, the reusable template for a session's container, and it denies network access by default:

```json
{
  "networking": {
    "type": "limited"
  }
}
```

Three optional fields opt in to access. `allowed_hosts` lists the hosts that may be reached. `allow_package_managers` defaults to `false` and permits PyPI, npm and similar registries when `true`. `allow_mcp_servers` also defaults to `false` and permits the MCP server endpoints configured on the agent. She adds each field when the agent needs it. Hosts placed in `allowed_hosts` are open to the sandbox and are also the only hosts that `web_search` and `web_fetch` can return content from.